**Decision guide: which use of MCP fits your role**

The Model Context Protocol (MCP) is an open standard for connecting AI to external systems. Applications expose their tools and data through MCP servers, and AI assistants connect to those servers through MCP clients. Anthropic positions the protocol for three audiences, and the starting point differs for each.

**If you want your work apps linked to an AI assistant**, you are in the consumer group. Anthropic says consumers can connect their favorite tools to AI instantly, with no technical knowledge required. In Claude, the MCP Servers that you can connect to instantly are known as Connectors, and they give you a straightforward way to link Claude to your work apps.

**If you are building an agent or assistant**, implement an MCP client. Once it has one, your agent can connect to thousands of MCP-compatible applications and community-built servers, from specialized coding tools to enterprise workflow platforms, with no custom integration for each.

**If you are building an application that agents should use**, MCP gives you a standardized way to build the integration once and have it work with any compatible AI.

**If you are bringing AI into an organization**, Anthropic's claim is that enterprises gain secure, IT-controlled AI connectivity that scales across the organization. Where an MCP server sits behind your firewall, agents can reach it through MCP tunnels.